"Should I build this piece by piece or take the ready-made option?" Devon, an IT administrator at a design agency, was adding an outside service to @Claude, the agent his colleagues tag in Slack. The admin UI offered a template for that exact service, and he wasn't sure whether configuring it manually was the more proper route.

The `config-guide` skill in the claude-tag-troubleshoot plugin (repository anthropics/claude-tag-plugins) gives direct advice: "Use a preset whenever one exists for the service you're integrating." A preset is a one-click integration template. It creates the credential, the network rule and, where applicable, the MCP server entries, which saves hand-authoring each piece. Since a preset exists for his service, Devon opens claude.ai → admin settings → Claude in Slack, selects the identity profile, opens Presets and adds it, completing any provider consent flow if prompted.